**Showing compacting status in a TypeScript Agent SDK app**

To show that a session is compacting, watch the message stream from `query()` for a system message with the `status` subtype. The value `"compacting"` is the only string its `status` can take, and the alternative is `null`. The same message may include `compact_result`, set to `"success"` or `"failed"`, a `compact_error` string, and a `permissionMode`. The TypeScript Agent SDK calls this type `SDKStatusMessage`.

```typescript
import { query } from "@anthropic-ai/claude-agent-sdk";

for await (const message of query({ prompt: "Hello" })) {
  if (message.type === "system" && message.subtype === "status") {
    console.log(message.status, message.compact_result, message.compact_error);
  }
}
```